`sts:GetWebIdentityToken` must be allowed on the workload's IAM role, with `"Resource": "*"`, before that workload can use STS-based Workload Identity Federation (WIF) for the Claude API. This grant is separate from the account-level outbound web identity federation flag, and both are required. The policy goes on the role that the Lambda function, EC2 instance, or ECS task runs as:

```json
{
  "Version": "2012-10-17",
  "Statement": [
    {
      "Effect": "Allow",
      "Action": ["sts:GetWebIdentityToken"],
      "Resource": "*"
    }
  ]
}
```